A `role: "system"` message that carries `tool_addition` or `tool_removal` blocks has two placement constraints in the Claude Messages API. First, it must meet the usual placement rules that govern every mid-conversation system message, meaning any system-role entry appended inside `messages`. Second, it cannot directly follow a paused turn. These blocks offer and withdraw tools as part of mid-conversation tool changes, a beta feature that needs a beta header and runs on the models that support mid-conversation system messages, such as `claude-opus-5-5`.